Priya reviews configuration changes for an infrastructure team. A colleague tells her that because the built-in rules are locked in, developers can't make Claude Code trust a new storage bucket or domain. She wants to know if that's true before signing off.

It isn't. In Claude Code's example `settings-hipaa.json`, from the anthropics/claude-code repository, the `"$defaults"` pin in the auto mode `environment` list keeps the built-in sensitivity entries. Auto mode is the mode where a classifier reviews each action in place of a person. The pin doesn't limit what the data exfiltration rule trusts, though. A developer's own `environment` entries are still added to the list, and the rule treats the repositories, domains, and buckets listed there as trusted. Priya corrects the review note: the built-in entries are preserved, but developers can still extend what counts as trusted.